When a company wants to weigh Claude Code against Copilot, Cursor or another AI coding tool, it needs Claude Code's numbers in a form it can export. Figures such as commits created, pull requests opened, accepted and rejected edits, and estimated cost per model are available per day for usage on the Claude API. They come from the Claude Code Analytics API, which belongs to Anthropic's Admin API and is served at `/v1/organizations/usage_report/claude_code`.